**Q: If I've nailed authentication and know exactly which agent is calling, why do I need a separate layer on top of that?**

Knowing which agent is calling says nothing about what it should be allowed to do. Anthropic's guide "Zero Trust for AI agents" points out that even perfectly authenticated agents cause damage when they are granted excessive permissions. The authorization layer, which the guide covers under access control and privilege management, addresses that problem by enforcing Least Agency. Least Agency means each agent receives only the access required for its specific function. Authentication proves the agent's identity, while authorization limits that identity to the access its job needs.